**Our Admin API call to attach an EFS bucket failed. Where do I find the reason, and might the workspace be left half updated?**

Read `error.details.error_code` first. For attach requests in the Enterprise Frontier Safeguards (EFS) beta, the codes are `human_review_on_with_external_storage`, `approval_required`, `baa_confirmation_required`, `workspace_policy_violation`, `transcripts_storage_required`, `storage_not_attachable`, and `storage_profile_mismatch`. For example, `storage_not_attachable` can mean that the bucket isn't activated or that `external_storage_id` doesn't name External Storage in your organization.

As for partial updates, a request that fails with one of these codes leaves everything unchanged, with one exception: the error's `message` may list changes that were saved. Check the `message` before you correct the request and send it again.